**`tools` and `extra_dispatch`: the two extension points of `run_agent`**

`tools` and `extra_dispatch` are the arguments of `run_agent` where domain logic enters the Claude Cookbook recipe "Async multi-agent orchestration" (June 2026, Anthropic Python SDK). A custom tool's definition goes into `tools`, and its handler goes into `extra_dispatch` under the tool's name. The recipe's demo `sleep` tool is attached to helpers in exactly this way, and a real domain tool takes the same two places:

```python
tools=[SLEEP, *BASE_TOOLS],
extra_dispatch={"sleep": dispatch_sleep},
```